A wholesale distributor needs an agent to turn messy supplier sheets into one clean price list. The developer wrote a loop that inspects the result and sends "try again" whenever a column is wrong.

Claude Managed Agents can do that iteration itself. A session, one run of the agent, is kicked off with either `user.define_outcome` or `user.message`, never both. When the job is one deliverable, like this price list, `user.define_outcome` plus a rubric is the default. The harness that Anthropic runs iterates and grades the work until the rubric passes.

A rubric is a set of explicit, independently gradeable criteria. "A good price list" is too vague, whereas "a CSV with a numeric `price` column per SKU" can be graded. The developer drops the retry loop, sends `user.define_outcome` with that rubric as the kickoff, and does not pair it with a `user.message` kickoff.